**Ctrl+C twice inside `/permissions` in Claude Code: does it quit?**

Not in three of its views, as of Claude Code 2.1.318. That release changed the rule details view, the built-in rules view and the delete confirmation view of `/permissions` to use the standard dialog. In those views, pressing Ctrl+C twice now goes back or cancels instead of quitting. For example, a double Ctrl+C while you are being asked to confirm deleting a rule no longer quits Claude Code. The changelog entry names only these three views of `/permissions`.